**Agent updates merge like a patch, right? I'd only send the toolset I'm editing.**

Not for `tools`. In the Claude Managed Agents beta on Amazon Bedrock, an update that sends `tools` (C#, Go: `Tools`) replaces what the agent had, so the request has to carry everything in `tools` that should survive.

The risky omission is a `configs` entry, the per-tool setting inside a toolset, that turns a tool off. Leave that entry out of the update and the tool can become enabled, because it falls back to the toolset's settings. Read the agent before you edit it, change the parts you need, and send back the complete `tools` value, including the other toolsets and the entries that disable tools.